Saga — Project Tracker for AI Agents supports batch operations, which act on several items in a single call. Its listing in the Claude marketplace names two of them: creating multiple subtasks and updating multiple tasks. Among the plugin's tools is `task_batch_update`, which appears in the tool list alongside `task_update`.